# The NPI Registry Connector: What It Connects Claude To

Covered healthcare providers in the United States are required under HIPAA to have a National Provider Identifier (NPI), a unique identification number of 10 digits. These numbers are held in the National Plan and Provider Enumeration System (NPPES), a registry of the Centers for Medicare & Medicaid Services (CMS). The NPI Registry connector links Claude to that system through the CMS NPPES NPI Registry API v2.1, so that Claude can validate, look up and search US providers. The integration depends on Claude's ability to use remote connectors.

The registry holds millions of entries of two kinds. Individual providers, such as physicians, nurses and therapists, are NPI-1 records. Organizations, such as hospitals, clinics and pharmacies, are NPI-2 records.

Three core tools make up the connector. `npi_validate` checks an NPI number, `npi_lookup` fetches the provider record behind a number, and `npi_search` discovers providers through flexible queries.

The provider data includes self-reported information from NPPES enrollment records. Examples are legal business names, practice locations, mailing addresses, NUCC healthcare provider taxonomy classifications, state licensing information and optional health information exchange endpoints. Because the provider supplied the license numbers and states, an NPI record does not prove licensure. CMS warns that issuing an NPI does not ensure or validate that a provider is licensed or credentialed, and the state licensing board is the place to confirm that a license is active.